Should a weather-analytics team create a new ConfigMap for its private mail certificate, or reuse one? Their forecasting agents run on self-hosted Claude Managed Agents on Kubernetes, and the mail server's certificate is signed by the team's own certificate authority.

The value of `server.trustedCA.configMapName` decides it. When that value is already set, the certificate is added to the `ca.pem` of the ConfigMap it names, because other connections can use that file. When it is unset, the team creates a ConfigMap and sets the value to `cma-trusted-ca`:

```bash
kubectl -n cma-server create configmap cma-trusted-ca --from-file=ca.pem
```

Both routes end with a server restart, done on Kubernetes by the procedure for applying a change to the settings file. A restart fails a risk detection check that is running.